The shared company profile used by Anthropic's claude-for-legal plugins holds nine items, according to the corporate-legal plugin's cold-start-interview skill: practice setting, company name, industry, what the company sells, size, jurisdictions, regulators, risk appetite and escalation names. The skill says these should not be asked again if the profile exists. Questions specific to a plugin, such as playbook positions, review framework, house style and supervision model, stay with that plugin.